After an outage garbled a day of output, a pharmacy-shelf label generator decides to redo the work at its own expense. Its developer's first draft strips the customer's identifier from those Claude API requests so that the store chain won't be charged.

The identifier should stay. In Linked billing (Claude Platform OAuth, beta), the operator, meaning the company running the app, sends the customer's user profile ID in the `anthropic-user-profile-id` header whoever pays. The Python SDK sets it from `user_profile_id`. The header makes the request count in that profile's usage. The payer is chosen by `billing_policy`: to pay itself, the operator leaves the field out or sets it to `{"type": "billing_policy", "bill_to": "self"}`.

One exception applies. If Anthropic has limited the operator's organization to billing customers, the Claude API refuses operator-paid requests with `linked_billing_required`.